**Q: Is there a reference plugin from Anthropic that I can look at before building my own Claude Code plugin?**

Yes. Anthropic's `claude-plugins-official` repository on GitHub contains one at `plugins/example-plugin`. Its README describes it as "A comprehensive example plugin demonstrating Claude Code extension options." It covers three kinds of extension: skills, which live in the `skills/` directory; commands in the legacy `commands/` layout; and MCP servers, meaning external tool integrations through the Model Context Protocol, configured in `.mcp.json`. Because it sits under `/plugins`, it belongs to the group of internal plugins that Anthropic develops and maintains itself.